Scripts that manage an organization through the Admin API will mostly have nothing to call on Claude Models on Google Cloud (Anthropic managed), where the larger part of that API is unavailable. The Claude Console has a restriction of its own. It is reached by way of the Google Cloud console, and an identity whose predefined role lets it call models does not get in on that basis. The single predefined role that opens it is `roles/claude.admin`.